When the runs of a Claude Managed Agents agent should return to the default execution principal, an update can send either null or the service account type:

```json
{"execution_identity": {"type": "service_account"}}
```

Any value supplied here replaces the earlier one in full and is not merged with it, whereas a request without the field changes nothing about the principal. The field is `execution_identity`, part of the beta Update Agent endpoint at `POST /v1/agents/{agent_id}`.